Hours can be all that separates a published patch from an exploit, according to Anthropic, and a security team whose response takes days cannot keep up with that pace. This mismatch is the basis for the seventh item in the list of what to do now in "Preparing your security program for AI-accelerated offense," the post Anthropic published in the week it announced Project Glasswing. That item is titled "Shorten your incident response time."